Much of a latency investigation can go ahead in a Claude API project that has no way to test answer quality: the wait can be profiled, options listed and diffs proposed. The step that cannot be done is confirming that a faster version still answers as well as the old one, because that takes an eval. A project missing one can have it built with the `/claude-api build-eval` subcommand.